Three holds were requested at a public library's chat desk, but only two showed up in the patron's account, and the logs record no failure. The assistant runs on `claude-opus-5-6` through the Claude API, and its `place_hold` tool is locked to a JSON Schema.

This is a known outcome of strict tool use, the mode turned on by `strict: true` in a tool definition. Even in strict mode, a call might fail to match its schema, or it might name a client tool (one the application supplies) that the request never listed. On models later than Claude 5.5, the response can then contain fewer tool calls than expected, and no error is raised.

The library's code therefore cannot read a clean response as proof that every action was issued. It should count the `tool_use` blocks it received and compare them with the holds the patron asked for.